Scaling its Claude implementation efficiently became possible for Palo Alto Networks through two Google Cloud features, according to its case study. One was provisioned throughput. The other was a unit of measurement that Director of Engineering Gunjan Patel described as granular and based on usage, with flexibility in commitment periods and pricing structures. That unit is the Generative Service Unit, or GSU.